**Briefing: Pitfalls and Assumptions in Zoom MCP Design**

**Subject.** design-mcp-workflow is a skill in the partner-built Zoom plugin, found in the GitHub repository anthropics/knowledge-work-plugins. Its purpose is to design a Zoom MCP workflow for Claude, meaning one in which a client reaches Zoom through tool calls. It is intended for three situations: judging whether Zoom MCP fits a task, planning tool-based AI workflows, and separating what MCP is responsible for from what the REST API is responsible for.

**Scope.** The skill covers MCP fit assessment, REST API vs MCP boundaries, hybrid architectures, connector expectations, and Whiteboard-specific MCP routing.

**Mistakes it warns about.** Three errors are named as common:

1. "Using MCP for deterministic backend jobs that should stay in REST"
2. "Treating MCP as a replacement for all API design"
3. "Ignoring client transport support and auth requirements"

**How the warnings relate to the rest of the skill.** Mistakes one and two both involve stretching MCP over work that it should not take on. They correspond to two covered topics, the assessment of MCP fit and the boundary between the REST API and MCP. A backend job that is deterministic and belongs in REST should remain there, and adopting MCP does not remove the need for API design.

Mistake three has a direct counterpart in the skill's workflow. The fifth and final step tells Claude to call out, explicitly, the assumptions that a Zoom MCP design makes about transport, auth, and client capability. Transport and auth thus appear twice in the skill, once as things that designers commonly ignore and once as things that Claude is instructed to state openly.